**Prerequisites for improving a Claude prompt**

The prerequisites for improving a prompt for Claude are three, according to a reference answer in the evaluation set of the July 2024 Claude Cookbook guide "Retrieval augmented generation". They are clear success criteria, ways to empirically test against those criteria, and a first draft prompt to improve. All three should be in place before the improvement work begins.